**`incomplete_content`**

`incomplete_content` is a field of a paused response in Resumable Messages, the beta Claude API feature that spreads one assistant turn over several requests. It holds output that was unfinished when the turn paused. The field is for information only, and its items must not go back in `messages`, since the API replays incomplete blocks when the turn resumes. A text block cut off mid-word appears like this:

```json
"incomplete_content": [{ "type": "incomplete_text", "text": "An ind", "citations": null }]
```